Sending a Claude Docs, Sheets or Slides file to Google Drive, saving a file from an artifact's page, and exporting a Claude Docs document on claude.ai all land under one Compliance API activity type. So do document exports made through the Claude Docs connector by Claude or by an artifact's code. The number of records is not an exact count of exports: a single export may produce several, and certain exports by artifact code produce none. The type is `claude_artifact_exported`:

```
GET /v1/compliance/activities?activity_types[]=claude_artifact_exported
```